To learn what MCP requires today for headers such as `Mcp-Method` and `Mcp-Name` on the Streamable HTTP transport, an implementer should consult the current Model Context Protocol specification and its changelog. The proposal behind those headers records the design as it was accepted, so details can differ: its test tables give `-32001` for `HeaderMismatch`, which is now `-32020`. That historical document is SEP-2243, created on 2026-02-04 and marked Final.